"Claude & the self-driving company", a Code w/ Claude 2026 session, describes keeping a single append-only log of all unstructured activity in a company. Append-only means that new entries are added while earlier ones stay as they were written. The session gives coding sessions, Slack and calls as examples of the activity that goes into this log.